Knowing what a task is and knowing how to phrase a strong prompt for it are different things. On May 10, 2024, Anthropic released a tool in the Developer Console aimed at the second problem: it helped developers steer Claude toward producing a high-quality prompt fitted to their own task. Anthropic called this tool the prompt generator.